**Q: New admin here. Can users ignore the restart prompt forever after I change their inference credentials on the bootstrap server?**

Not in Claude Desktop 1.40609.0 and later. Inference credentials from a bootstrap server (the endpoint that returns each user's configuration) apply only after a restart. So do local servers in `managedMcpServers` and, before Claude Desktop 20.12914.0, the model list. The app prompts the user to restart.

The user can keep working for `relaunchEnforcementHours`, which is 24 hours by default. After that window, the app blocks further use until it restarts. It relaunches on its own after two minutes with no keyboard or pointer input and no Claude task running. In 20.12914.0 or later, that relaunch can also wait for certain unfinished work or, on a Mac, a locked keychain.